**How to work with the keyboard and fullscreen changes in Claude Code 2.1.238 and 2.1.239**

These steps cover the terminal prompt in Claude Code after two consecutive releases.

1. **Choose a key style.** The `keybindingFlavor` setting arrived in 2.1.238. Leave it at its default, `"classic"`, to keep the existing behavior, or switch to Bash-like editing with:

   ```
   keybindingFlavor: "readline"
   ```

   With that value, Ctrl+W deletes back to the previous whitespace, as Bash does.

2. **Use the word keys on 2.1.239 or later.** That release extended `"readline"` to match Bash for word movement. Alt+F and Ctrl/Option+→ stop at the end of the word. Alt+D deletes to that point, and Ctrl+Y pastes the deleted text back. Punctuation counts as a word separator.

3. **Expect fullscreen on more setups.** Version 2.1.239 added the one-time offer of the fullscreen renderer on Bedrock, Vertex, Foundry and other setups that had been excluded. A new install on one of those setups starts in fullscreen.

4. **Repaint the screen without clearing the conversation.** In fullscreen, Ctrl+L and Cmd+K always just repaint as of 2.1.238. The double-press shortcut for `/clear` was removed, so pressing either key twice no longer runs it.

5. **Read MCP status correctly.** The same 2.1.238 release changed the output of `claude mcp list` and `claude mcp get`. A server that is disabled shows as `⊘ Disabled`, and Claude Code does not connect to it to check its health.